The developer of a brewery's fermentation tracker is about to split a code review among parallel Claude workers and wants verified facts back, with no storytelling. The open question is what standing instructions each worker should carry.

Claude Platform's orchestration mode example gives subagents a system prompt separate from the main agent's. In Python:

```python
subagent_system = (
    "You are one agent in a larger parallel fan-out, assigned a single subtask. "
    "Investigate it directly, using bash to check facts rather than guessing, and finish "
    "by calling report_findings exactly once. Return findings, not narration."
)
```

The text covers the role (one agent among many), the scope (a single subtask), the method (direct investigation, with bash instead of guesses), the exit (one call to the custom `report_findings` tool) and the output style. It is passed as `system=subagent_system`, while the subtask itself goes in as the first user message.